Nutrient PDF Editor, a plugin in the Claude marketplace for viewing and editing PDFs from Claude, writes its changes to the user's own file. Its listing says that "every edit saves straight back to the file on your machine, without leaving the chat." By that description, each edit goes to the PDF stored on the user's computer while the user stays in the Claude conversation.